The Drafts MCP server, listed among the plugins in the Claude marketplace, is a Model Context Protocol server for interacting with the Drafts app on macOS through AppleScript. Its list of 19 tools includes these four:

```
drafts_flag
drafts_archive
drafts_inbox
drafts_trash
```

Each name joins the prefix `drafts_` to a single word: flag, archive, inbox or trash.